When a new release of the tunnel proxy appears, the operator of an MCP tunnel on Claude Platform (research preview) should notice it and update the deployment's images. Staying current therefore requires following proxy releases. The recommended form for identifying the images, before and after such an update, is a pin to the SHA-256 digest.